An operations team is building an agent that tidies up a company wiki. They want a person to sign off before certain actions run. Their workaround so far is asking the agent to write "May I proceed?" and having someone type yes.

In Claude Managed Agents (beta), the event for this decision is `user.tool_confirmation`. It approves or denies a tool call when a permission policy requires confirmation. One event type covers three kinds of call: prebuilt agent tools (bash, file operations and so on), MCP server tools, and your own custom tools.

With a permission policy that requires confirmation for the relevant calls, the team can show a reviewer an approve button and a deny button, and send either choice as a `user.tool_confirmation` event. The decision is then tied to the tool call, where the typed yes was just another chat message.